**Q: I'm a developer wiring Paddle into our app. From what I've heard, the Claude plugin only handles finance tasks, so it has nothing for me, right?**

That belief is mistaken. Integration is one of the three workflow areas in the Paddle listing on the Claude marketplace, alongside pricing and billing. According to the listing, an agent connected to the Paddle MCP server, the hosted service that the agent reaches over HTTPS, can do three developer tasks. It can generate integration code. It can configure webhooks, which are HTTP notifications sent to your application when events occur. It can also simulate events for testing.